**Not every server timeout comes with a token**

An application using Resumable Messages (beta) on the Claude Messages API cannot assume that a `server_timeout` response is resumable. Some of these truncated responses supply a token for picking the turn back up, and others fall into the no-token case that Resumable Messages troubleshooting addresses. One value separates them: the `type` inside `stop_details.resumption`. Resume with that object's token when it reads `available`, and follow the troubleshooting path for anything else.